# Three ways to flip a switch in Claude Code: `/config`, settings keys, and environment variables

Some Claude Code features can be controlled from a row in the `/config` menu, from a key in a settings file, and from an environment variable that lasts for one session. The names differ between these layers, so they are worth learning side by side.

| Feature | `/config` row | Settings key | One-session variable |
| :- | :- | :- | :- |
| Recap after time away | **Session recap** | `awaySummaryEnabled` | `CLAUDE_CODE_ENABLE_AWAY_SUMMARY` |
| Artifact tool | **Artifacts** | `enableArtifact` | `CLAUDE_CODE_DISABLE_ARTIFACT` |

The recap is the one-line summary shown when you return to the terminal after a few minutes. Turning off **Session recap** stops it, and so does `"awaySummaryEnabled": false`. Its variable takes precedence over the key in both directions, so one session can gain a recap that the key disables or lose one that the key allows.

The Artifact tool publishes session output as a private web page on claude.ai. Setting `CLAUDE_CODE_DISABLE_ARTIFACT` to `1` turns it off for a single session. Switching the **Artifacts** row off does two things: Claude Code writes `enableArtifact` to your user settings, and it clears `disableArtifact`. That older key is deprecated. A value of `true` is still honored as `enableArtifact: false`, whereas `false` is ignored and the key should simply be removed when you want the tool left on.

Rows in `/config` are not always visible. **Push when Claude decides**, the row for `agentPushNotifEnabled` (which lets Claude send push notifications to your phone), appears only when feature-flag fetching is on.